`safeguards_storage` must name the same bucket as `transcripts_storage` when the Admin API turns on Enterprise Frontier Safeguards (EFS) for an existing Claude Platform workspace. Both fields go in one request, which attaches the bucket and turns off Anthropic Human Review. The spelling varies by SDK language:

| Language | Fields |
| --- | --- |
| Java, PHP | `safeguardsStorage`, `transcriptsStorage` |
| C#, Go | `SafeguardsStorage`, `TranscriptsStorage` |